**A Claude Code reply that stops at the request's output limit**

Each request allows a reply up to a maximum number of output tokens, and a reply that reaches the maximum ends there unfinished. Check the wording of the error to see whether you can adjust the limit. It is adjustable, subject to a cap on the value, when the message reads `Claude's response exceeded the ... output token maximum. To configure this behavior, set the CLAUDE_CODE_MAX_OUTPUT_TOKENS environment variable.` The Claude Code setting to use in that case is the `CLAUDE_CODE_MAX_OUTPUT_TOKENS` environment variable.